Kenji, a freelance developer, wants to suggest a new capability for the Model Context Protocol (MCP). He opens the forum-style tab of the modelcontextprotocol/modelcontextprotocol repository on GitHub and finds that he cannot start a thread. He suspects his account is broken.

His account is not the cause. Only people with write access to that repository can open a GitHub Discussion there. Those Discussions hold announcements and also meeting agendas and notes, which sit in the Meeting Notes categories.

Ideas, feature requests and questions start on the MCP Contributor Discord instead, at discord.gg/modelcontextprotocol. Kenji should post his suggestion there, knowing that responses are best-effort, and turn to the repository's Discussions when he wants to see announcements or what a meeting covered.